**Q: Default alpha, power and dropout in the clinical-trial-protocol skill?**

Alpha, the Type I error rate, defaults to 0.05 (5%). Power defaults to 0.80 (80%), and the expected dropout rate to 0.15 (15%). Step 4 of the clinical-trial-protocol skill in Anthropic's life-sciences repository uses these same three values for continuous and for binary primary endpoints, and treats them as optional parameters of the sample size calculation. The user is asked whether to change them, and the default answer is No:

```
Optional parameters (press Enter to use defaults):
- Alpha (Type I error rate): 0.05 (5%)
- Power: 0.80 (80%)
- Expected dropout rate: 0.15 (15%)

Would you like to customize these optional parameters? (Yes/No, default: No)
```